**Q: To avoid leaking my held-out set, I assumed I should never save test-case transcripts to disk while tuning my Claude app. Correct?**

No, save them. In eval hill-climbing, cases are split into a train set, which you read while iterating, and a held-out test set, whose change versus the starting point is the result that counts. The wall between them is enforced at hand-off: the Analyze step, which reads failures and proposes the next change, is passed only the train files.

Withholding test traces from disk is the wrong mechanism, because the report and the final before/after pairs need them. Write every case's transcript, test cases included, to `vN/traces/<id>_rep<k>.json` in the round's directory, and restrict what the analyzer receives.